At a game studio, IT manager Hana set a cleanup period of 30 days in the main Claude Code policy file. Developers' machines use 7, and she can't see why.

Claude Code managed settings files are the organization's policy files: `managed-settings.json`, merged first, and then the `*.json` files in `managed-settings.d/`, merged alphabetically. When two of these files set the same single value, such as `"model": "opus"` or `"cleanupPeriodDays": 7`, the later file's value replaces the earlier one.

Hana's `managed-settings.json` contains:

```json
{ "cleanupPeriodDays": 30 }
```

A colleague's `managed-settings.d/20-security.json` contains:

```json
{ "cleanupPeriodDays": 7 }
```

The second file is merged later, so 7 wins. To get 30, Hana can remove the key from `20-security.json` or set it in a file that sorts after that one.